**`headersHelper` and plugin options in Claude Code**

An MCP server's `headersHelper` command in a Claude Code plugin is refused when it references a `${user_config.*}` plugin option, because the substituted value would reach a shell:

```text
headersHelper for MCP server 'internal-api' references ${user_config.*}. The substituted value would be passed to a shell; read the value inside the helper script instead (e.g. from an env var set in the server's "env" block).
```

You can move `${user_config.KEY}` into the server's `headers` field, which is not shell-parsed. You can also read the value within the helper script, for instance from an environment variable defined in the server's `"env"` block.